After fixing one sentence in the skill that formats his weekly sales report, Devin tried to use the new version right away and found that it wasn't available yet. He wondered whether the save had failed.

His company has skill scanning turned on in Claude Desktop on third-party (3P). This feature checks user-added skills for signs of malice, and in Claude Desktop 20.10192.0 or later it checks uploaded plugins too. A scan starts each time a user creates, uploads, or edits a skill or plugin in the app, or has Claude save one. An edit counts, so Devin's small fix started a scan.

He can't use the new version until that scan finishes, so the right step is to wait for the result. If the version fails the scan, the app blocks it.